A payments company runs a support assistant on the Claude API. Its security lead hears that Anthropic may ask the team to look into particular conversations, and she wants to know how the request arrives and how to answer it.

In Enterprise Frontier Safeguards, which is in beta, that request is a Safety Case: it asks your team to investigate a set of messages. The exchange happens in your Case bucket, the storage bucket selected under **Safety Case and Transcript storage**.

1. Anthropic writes the Safety Case as a JSON file, with a Transcript file for each message that Anthropic has a copy of.
2. Your team investigates and writes a response file to the same bucket.
3. Anthropic closes the Safety Case.

Anthropic can also write Safety Notices, which are messages about your Safety Cases.